A workload that already has an Azure managed identity, an AWS IAM role or a GitHub Actions token can use it to reach the Claude Platform with no static Anthropic key. The same applies to a GCP or Kubernetes service account, to Okta, and to other OIDC-compliant providers. Reusing an existing identity in this way is how Workload Identity Federation (WIF) authenticates workloads.